# Reference: how several October 2026 Claude Platform features are switched on

Previews and betas on the Claude Platform are enabled in different ways.

**Header plus configuration: dynamic workflows.** Claude Managed Agents gained this beta on October 9, 2026, under the `managed-agents-2026-04-01` beta header. An agent facing work with many pieces can write a workflow, which is a program that runs many agents in phases and combines their results. The server executes it in the background as a workflow run. Set the agent's `multiagent` field to:

```json
{"type": "multiagent_20261001", "workflows": {"type": "enabled"}}
```

The system prompt tells the agent when to start a run, and `workflow_run.*` events on the session's event stream report on it.

**Header for some models: fast mode.** Claude Opus 5.5 left research preview on October 15, 2026. It stopped needing an access request or the `fast-mode-2026-02-01` header, although sending the header still works, and it received a default fast mode rate limit in the Start, Build, and Scale tiers. Claude Opus 5 and Claude Opus 4.8 remained in research preview and still need the header.

**Existing key: Compliance API.** For Claude Enterprise organizations, two betas use the existing Compliance Access Key. On October 8, the chat endpoints added chats from the unified Claude experience. On October 15, `GET /v1/compliance/organizations/{org_uuid}/user_preferences` (scope `read:compliance_user_data`) began returning members' saved **Instructions for Claude** from claude.ai and **Global instructions** from Cowork. Downloading Claude Docs documents as Word files also arrived in beta on October 8.

**Console setting: OpenTelemetry export.** This beta, launched October 14, traces Messages API requests and Managed Agents sessions. The Python, TypeScript, C#, Go, Java, PHP, and Ruby SDKs emit spans. Spans from the API require an OpenTelemetry destination added in the Claude Console.